Who answers when a Claude Managed Agents tool call pauses for permission? Your application does, either by asking a person or by applying a rule of its own, and by denying whenever it runs unattended. In a Go stream loop built on the Anthropic SDK's beta API, that logic goes into a function you supply, with the signature `approve(e anthropic.BetaManagedAgentsStreamSessionEventsUnion) bool`. A batch job that always runs with nobody watching can use the simplest form:

```go
func approve(e anthropic.BetaManagedAgentsStreamSessionEventsUnion) bool {
    return false // unattended: deny
}
```